Picture an inventory agent whose tool calls depend on Claude API output conforming to a schema that the developer provided. If the output never matches that schema, acting on it would mean executing tools from nonconforming data. The Claude API flags this case by setting the response's `stop_reason` to `schema_enforcement_failed`. On seeing that value, the application throws the output away and executes none of the tools from that response.